Before signing off on a junior's price target, a supervising analyst named Oluwaseun wants a quick way to test whether the number is believable. The valuation-methodologies reference of the initiating-coverage skill, part of the equity-research plugin in Anthropic's anthropics/financial-services repository, lists five sanity checks for cross-checking a valuation.

Historical multiples ask whether the current valuation is in line with history. Peer comparison asks whether the premium or discount to peers is justified. Implied growth asks what growth the market is pricing in. Implied returns look at the IRR (internal rate of return) from the current price to the target price. Market cap analysis asks whether the total market cap makes sense. Oluwaseun can put these five questions to the junior in order and expect an answer to each.